**What's the quickest curl call to see which Claude Academy courses people in my org are taking?**

Use the List Academy Enrollments endpoint of the Claude API (a beta endpoint), `GET /v1/organizations/academy/enrollments`. Each enrollment it returns shows one member's progress in one Claude Academy course:

```bash
curl https://api.anthropic.com/v1/organizations/academy/enrollments \
    -H 'anthropic-version: 2026-10-21' \
    -H "Authorization: Bearer $ANTHROPIC_API_KEY"
```

`$ANTHROPIC_API_KEY` has to hold an Admin API key with the `read:academy` scope. The endpoint works for Claude Enterprise organizations only. Claude Platform (Claude Console) organizations can't use it, and neither can organizations with HIPAA readiness enabled. With no query parameters you get up to 20 enrollments, sorted by `created_at` with the newest first.